The `k12-lesson-differentiation` skill in Anthropic's k12-teacher-skills repository gives Claude instructions for English language arts lessons it cannot read. If an uploaded file is unreadable on the first attempt, Claude should surface the error clearly and ask the teacher to re-share it. If a linked URL fails to fetch or returns unusable content, Claude should likewise report the error and ask the teacher to paste the lesson text or upload the file. Both cases end with the same warning: "Do NOT silently fabricate a lesson."